**Q: I'm new to this. In the Claude Cookbook's orchestrator-workers example, the planning model just answers with text. How does the Python code get a usable to-do list out of that?**

The orchestrator (the LLM that plans the subtasks) replies in XML, and three lines take that reply apart:

```python
analysis = extract_xml(orchestrator_response, "analysis")
tasks_xml = extract_xml(orchestrator_response, "tasks")
tasks = parse_tasks(tasks_xml)
```

`extract_xml(text, tag)` is a helper that uses a regex to pull out the content of a named tag. The first call captures the orchestrator's explanation of the task, and the second captures the block of subtasks. `parse_tasks()` then reads that block line by line and returns a list of dictionaries, each with a `type` and a `description`. Those dictionaries are what the worker LLMs are later given.